**Organization defaults for skills in Claude**

Skills extend Claude with specialized knowledge and workflows. On Team and Enterprise plans, whether a member can distribute a skill depends partly on settings held at the organization level, and those settings don't start in the same position everywhere.

One such setting is the Skill sharing toggle. A Team plan has it on by default. An Enterprise plan has it on by default provided the organization hasn't set a skills preference.

Regulated organizations begin from a different position. Where an organization has HIPAA readiness or another regulated configuration, skill sharing is off by default, and so are skills themselves. Neither is permanently unavailable, because an admin can enable both. Two people on Claude Enterprise plans at different organizations can therefore see different options from the outset without anything being broken.

Publishing has a separate control. Publishing makes a member's skill available to the organization through the "Publish to org" button, and the organization's Publishing setting determines whether that is allowed. When the button can't be seen on a skill, the Publishing setting may be turned off. The other possibility has nothing to do with organization settings: the skill may not be one that the member created. Authorship is the part a member can check alone. If the skill is the member's own work and "Publish to org" is still absent, the person to ask is the organization owner.